**Q: I've estimated jobs for years, and outside processing affects the schedule as well as the cost. Am I right that `quote-build` in Claude for Manufacturing uses the supplier's lead time too, and not only the price?**

Yes. When the `supplier-quote-request` skill passes an awarded bid to `quote-build` as a sourced outside-processing line, which happens when a quote triggered the sourcing event, `quote-build` does two things with it. It cites the line on the internal sheet, and it puts the line's lead time into the date check. In the plugin's sample line for black oxide from Example Finishing, that lead time reads "5 working days from receipt of parts", so that is the figure the date check would receive.